A travel booking site runs its itinerary assistant on two EKS clusters. Setting up Claude API sign-in for the pods, the engineer is asked for the address of whoever signs their tokens and wonders whether one value covers both clusters.

On the EKS projected-token path of Workload Identity Federation, each cluster has a unique OIDC issuer URL. The AWS CLI retrieves it:

```bash
aws eks describe-cluster \
  --name <cluster-name> \
  --query "cluster.identity.oidc.issuer" \
  --output text
```

The output looks like `https://oidc.eks.us-west-2.amazonaws.com/id/6FA42E7BFDE8549CB...`. This URL is registered with Anthropic as the federation issuer, and it must exactly match the `iss` claim in the pod's token. The engineer runs the command once per cluster and registers one issuer for each. EKS issuers expose a public JWKS endpoint, so registration uses discovery mode.